**I assumed only a 200 counts as success. Verifying our Claude Enterprise MCP tunnel on Docker Compose gave me 202. Do I need to dig further?**

No, both values pass. When a member asks Claude to use a connector's tool, the stack's proxy (`mcp-proxy`) logs a `request completed` line, and a `status` of either `200` or `202` on it means the tunnel works. Two details have to match: the line's `request_host` must be that connector's hostname, and the line must date from the time of the test call. If the tunnel has several clusters or hosts, each one needs its own new line, unless your procedure names the install to test.